To change how one of his agents works, Anthropic sales rep Shahboz Ibragimov writes what he wants in plain language in the Slack channel for the Nakama, his fleet on Claude Managed Agents. Nobody else can post requests that alter the agents' instructions and system prompts. About every 15 minutes the channel is checked, and any request is picked up and applied. The agent that does this, and that updates instructions and the shared knowledge base between runs, is the coordinator, which he described in October 2026 as the fleet's operations manager.